The UI5 Modernization plugin, listed in the claude.com marketplace for SAPUI5 and OpenUI5 apps, lets users invoke its skills individually for targeted fixes. Its listing gives four examples:

```
/fix-deprecated-controls
/fix-js-globals
/fix-csp-compliance
/modernize-test-starter
```

This is the alternative to `/modernize-ui5-app`, which runs the whole five-phase workflow. The plugin requires a UI5 project with `ui5.yaml` and a clean git working directory.